Version 2.1 of the Contributor Covenant is the text from which Anthropic's Claude for Financial Advisors project adapted its community rules. The adapted document covers the project's commitment, expected and unacceptable behavior, scope, reporting and enforcement. It is the file CODE_OF_CONDUCT.md, the Code of Conduct of the GitHub repository anthropics/claude-for-financial-advisors.